**What do I need to harden when my async tool runs a real test process?**

*The Claude async tool loop tutorial fakes the slow work with a 10-second sleep. Mine launches a test runner that spawns its own processes and sometimes hangs.*

Two things need attention. First, put a time limit on the slow work itself so that every call ends. An async tool call on the Messages API is answered first with a running result and later with its outcome, and a hung job would never produce that outcome.

Second, check that your cleanup can still stop the real work, child processes included. The tutorial's Python cleanup, which runs when the loop stops, uses `stop.set()` and `executor.shutdown(wait=False, cancel_futures=True)` for its sleeping stand-in. After swapping in your runner, verify that the processes it spawned stop too.